While setting up sandboxes for a restaurant inventory agent, an engineer is tempted to paste the app's client identifier into the settings file, assuming more detail is safer. His back end already renews each restaurant's tokens.

He should leave it out. In Linked billing (Claude Platform OAuth, a Beta Service), a sandbox uses one customer's OAuth access token through a configuration profile whose authentication type is `user_oauth`. The profile lives at `configs/customer.json` inside the configuration directory, and this is its entire content:

```json
{
  "version": "1.0",
  "authentication": {
    "type": "user_oauth"
  }
}
```

Adding a `client_id` changes how the Anthropic SDK behaves: it then expects to find a refresh token in the file and refreshes the token itself. That conflicts with the sandbox rule that the refresh token stays out of the sandbox and the back end does the refreshing.